**Comparison: Two Ways Instructions Are Written in the claude-agent-sdk-python Repository**

Anthropic's repository anthropics/claude-agent-sdk-python holds the Claude Agent SDK for Python, which installs with `pip install claude-agent-sdk` and requires Python 3.10+. Written instructions show up in the repository in two different shapes, one in Python code and one in a Markdown file.

*In Python code.* The README's usage example for `query()`, the async function for querying Claude Code, builds an options object with a system prompt given as a string:

```python
from claude_agent_sdk import ClaudeAgentOptions

options = ClaudeAgentOptions(
    system_prompt="You are a helpful assistant",
    max_turns=1
)
```

*In a Markdown file.* The repository also contains `.claude/agents/test-agent.md`, an agent definition file for an agent called `test-agent`. This agent is a test fixture, and its own description reads "A simple test agent for SDK testing". Its settings are written as front matter, meaning fields enclosed between `---` lines at the start of the file:

```markdown
---
name: test-agent
description: A simple test agent for SDK testing
tools: Read
---
```

Below the front matter, the Markdown body carries the instructions under the heading `# Test Agent`: "You are a simple test agent. When asked a question, provide a brief, helpful answer."

| | README options example | `test-agent.md` |
|---|---|---|
| Format | Python keyword arguments | Markdown with front matter |
| Where the instruction text goes | `system_prompt` | Markdown body after the front matter |
| Other settings shown | `max_turns=1` | `name`, `description`, `tools: Read` |
| What the text asks for | A helpful assistant | Brief, helpful answers to questions |